**`tlsTerminate` uploads on Node and Bun**

`tlsTerminate` in Anthropic Sandbox Runtime (srt) handles a request body to a non-reading upstream differently by runtime. Node holds the body back. Under Bun, the proxy pauses a tunnel once 4 MiB of its request body is buffered, or once the shared 256 MiB is used, but that works only on connections handed over by a host. The proxy that `SandboxManager` runs accepts its own connections, and Bun keeps reading them while paused, so the upload is buffered in the SRT process without bound. The README calls this a runtime limitation and advises Node where a sandboxed process may upload more than the host can hold.